**Q: Who is Cooke, the company that shows up as a customer example in Anthropic's piece on monday.com?**

Cooke is a family seafood business that was founded in 1985 in Blacks Harbour, New Brunswick. Anthropic's article of August 20, 2026, on how monday.com rebuilt its work platform around agents, describes Cooke's growth from a single farm site holding 5,000 salmon into the world's largest family-owned seafood company, with operations in 16 countries. The article features Cooke as an example of a business that uses Claude together with monday.com, applying the pair to project delivery, resource management, and contract management.